How much scratch disk does a worker need to unpack one bundle? Yuki, a platform engineer at an online grocer, is sizing containers for a job that fetches multi-file Artifact versions, and so far she has guessed.

The Compliance API's version download, `GET /v1/compliance/apps/code/artifacts/{artifact_id}/versions/{version_id}` with `multi_file_format=zip`, has fixed ceilings she can plan around. They are expressed through the archive's index, `files.json`, whose `files` list covers what the ZIP holds and whose `omitted_files` list covers the version's files left out.

Together, `files` and `omitted_files` list at most 21,000 files, and none of them is over 32 MiB. The `size_bytes` values of the entries in `files` add up to at most 1 GiB. Because `size_bytes` is measured before compression, that 1 GiB bounds the included files once unpacked, and Yuki can add room for the ZIP and the index on top.